Mei has access to her institute's cluster and several batches of binder candidates to score. She is tempted to submit everything at once. The step catalogue of Binder Gauntlet, in Anthropic's anthropics/life-sciences repository, says that on a cluster or a machine with several GPUs the steps are independent, so she can start several in the background. These can be different batches, or different structure predictors over the same batch. The limit is the number of GPUs she has, or what her quota allows. If her quota covers four GPUs, she starts up to four. On a cluster, submitting beyond that gains nothing: the extra jobs just sit in the queue as `Pending`, and their deadlines keep running down while they wait.